`networking` (`Networking` in C# and Go) belongs in every request that creates a Claude Managed Agents (beta) environment. Leave it out and the environment might get `unrestricted` networking. The recommended choice is `limited`, paired with a list of just the hosts the agent needs, as in this Python call:

```python
environment = client.beta.environments.create(
    name="support-agent",
    config={
        "type": "cloud",
        "networking": {
            "type": "limited",
            "allowed_hosts": ["help.example.com"],
        },
    },
)
```

On Amazon Bedrock, some Managed Agents security settings are unavailable or have other defaults, so check what differs there first.